**Tokenless resend after a 400 in the Go, PHP and C# middleware**

`betafallback.BetaRefusalFallbackMiddleware()` (Go), `RefusalFallbackMiddleware` (PHP) and `BetaRefusalFallbackHandler` (C#) are the beta Claude SDK components that retry refusals, and each can resend a non-streaming retry once without its credit token after a 400 error. Go and PHP do it for any retry that had a token. C# adds a condition: the fallback entry must also have fields other than `model`.